**Finding an incident report by its ID**

Asked "what happened with INC-2023-Q4-011?", pure vector search produced unexpected results in a test from Claude Academy's "Claude with Amazon Bedrock" course. A different setup put the most relevant chunk on top: Section 10, Cybersecurity Analysis, at roughly 0.0325. Section 2, with related software engineering content, came next at roughly 0.0320, and Section 5 scored roughly 0.0308. That setup was hybrid search, combining vector embeddings with BM25 keyword matching, and it significantly outperformed each method used by itself.